**Retrying an MCP tool call without the required answer**

The retry below includes only a key the server never asked for, so required data is still missing. A stateless server responds by asking again: its `inputRequests` lists, for example, a `github_login` entry with method `elicitation/create`, `mode` set to `"form"`, a `message` and a `requestedSchema`. The result is labeled `"resultType": "input_required"`. This is the ephemeral workflow of Multi Round-Trip Requests, Model Context Protocol SEP-2322 (created 2026-02-03), a Final proposal preserved as accepted.

```json
{
  "jsonrpc": "2.0",
  "id": 3,
  "method": "tools/call",
  "params": {
    "name": "get_weather",
    "arguments": {
      "location": "New York"
    },
    "inputResponses": {
      "not_requested_info": {
        "action": "accept",
        "content": {
          "not_requested_param_name": "Information the server did not request"
        }
      }
    }
  }
}
```